# Recipe: a CI job that inventories Claude API files and skills

This recipe builds a small continuous integration (CI) step that prints the files and custom agent skills a team keeps on the Claude API.

**The two resources.** The Files API manages uploaded files that are used across multiple API calls, and the Skills API manages custom agent skills. Each has a `POST` and a `GET` endpoint, at `/v1/files` and `/v1/skills`. An inventory only reads, so it uses the `GET` endpoints.

**The credential.** Code in CI, like code on a server with an identity provider, authenticates with Workload Identity Federation. That method can supply an access token for direct HTTP requests. The script assumes that an earlier step stored such a token in a variable the team named `ACCESS_TOKEN`.

```bash
for resource in files skills; do
  curl "https://api.anthropic.com/v1/$resource" \
    -H "Authorization: Bearer $ACCESS_TOKEN" \
    -H "anthropic-version: 2026-10-21" \
    -H "content-type: application/json"
done
```

**The headers.** The script sends the three headers required on direct HTTP requests that call Claude. `anthropic-version` names an API version, and `2026-10-21` is an example value. `content-type` is `application/json`. `Authorization` carries the word `Bearer` followed by the token.

**A substitution to avoid.** `Authorization` can be left out only when `x-api-key` is set, and that swap does not work for this job. The legacy `x-api-key` header takes a Developer API key alone, while Workload Identity Federation hands the job an access token, which has to travel in `Authorization`.